Safety Cases API message reads (beta) carry three limits on Claude Platform on AWS and on Claude Models on Google Cloud (Anthropic managed), and all three hold for every read:

* One of the organization's Safety Cases has to list the message.
* The message can't be one that was sent with a user profile.
* The organization may send 40 message reads per minute, and reads past that number get a 429 error.

A Safety Case is a case that Anthropic sends an organization to investigate.